**A developer asks:** Pods on Kubernetes need the Claude API. SPIFFE federation or Kubernetes federation?

**Answer:** It depends on whether the cluster runs SPIRE, the reference implementation of the SPIFFE workload identity standard. If it does, Workload Identity Federation (WIF) with SPIFFE fits: pods fetch a JWT-SVID, a signed JWT identity, and exchange it with Anthropic. If the cluster has no SPIRE and you want to rely on its native projected service-account tokens, use WIF with Kubernetes instead. The SPIRE route also reaches beyond clusters. It applies wherever SPIRE Agent runs, which includes virtual machines and bare-metal hosts as well as Kubernetes pods.